To keep candidate screening tied to one fixed standard, Anthropic's Small Business plugin measures applicants only against what a role actually requires. Those requirements are written down as a rubric, and whatever happens downstream in the screening is judged by that list alone. The skill that works this way is hiring-screener, published in the anthropics/knowledge-work-plugins repository on GitHub.